A backend Zoom integration may need to reach every user in an account with nobody logging in and no user consent step. The Zoom plugin for Claude, a partner-built plugin in the anthropics/knowledge-work-plugins repository, describes in its scopes reference an OAuth type meant for this case. Its permissions (scopes) are admin-level and end in `:admin`, as `meeting:read:admin` does. The type is called Server-to-Server OAuth, abbreviated S2S.